**`hostContext.toolInfo.id` on Claude iOS**

`hostContext.toolInfo.id`, the instance ID that the host gives an MCP App widget, is `undefined` on Claude iOS when a stored conversation is rehydrated. Widgets that cache their server election key (the value used to pick the newest copy of a widget) in `localStorage` under this ID have no stable per-instance cache key in that situation. The widget should detect the `undefined` value and skip the cache.